The dot in a name like Claude Sonnet 5.5 does not appear in the alias that identifies the model in the Claude API. A hyphen takes its place, giving `claude-sonnet-5-5`, and Claude Opus 5.6 likewise becomes `claude-opus-5-6`. Current models with whole-number versions end at the major number: Claude Opus 5, Claude Sonnet 5, Claude Fable 5 and Claude Mythos 5 use `claude-opus-5`, `claude-sonnet-5`, `claude-fable-5` and `claude-mythos-5`.